A developer at a tutoring company wrote his Zoom integration to catch failed API calls, get a new credential and try again. His colleague asks whether reacting to failures is the right design. The token-lifecycle guide of the partner-built Zoom plugin says it is not: an access token should be refreshed before it expires, and API 401 (Unauthorized) errors should not be the trigger for a refresh. Zoom access tokens last 1 hour, and the guide recommends a 5-minute buffer. In code, that means comparing the stored expiry with the current time and refreshing when fewer than 300000 milliseconds remain:

```javascript
const expiresIn = token_expiry - Date.now();
if (expiresIn < 300000) {
  await refreshToken();
}
```

This applies to User OAuth and Device Flow, the flows that issue refresh tokens.